Gareth runs a side-project recipe app whose hosting bill climbs every month. He also has a notebook idea for a meal-planning tool with no code written yet, and he can't tell which deserves his free weekends.

Claude Code's `/big-bets` command, which finds and ranks large jobs by the money they could make or save, suits work and personal projects alike. It fits four situations:

* A growing cost, where it finds work that lowers one of your largest bills.
* Lost revenue, where it finds work that collects unbilled revenue or keeps customers from leaving.
* A goal that seems out of reach, where it shows what Claude could build and how long Claude would take compared with a human team.
* An idea, with or without a repository, where a description yields its possible worth and rank.

It is in public beta on some plans and unavailable in organizations with the HIPAA configuration.